Priya, a support engineer, inherited a Slack request channel from a colleague who changed teams. She would like routed requests to end up as Jira tickets, but she has no idea which outside tools were ever linked to the channel, and nobody left notes.

The quickest route is to ask Claude Tag, which is Claude in Slack. A connection is a link to an outside app, such as Jira or Google Drive, that Claude can use from the channel. To see which ones the channel has, Priya posts this message there:

```text
@Claude what can you access from this channel?
```

If Jira is not among them, an admin can add the missing connection. Triage itself works on Slack content alone, so the issue tracking connection matters only for the part she wants to add, which is filing routed items as tickets.